`.github/owner-baseline.json` is the baseline file of the `owner-liveness-sweep` action in the anthropics/claude-plugins-community repository. It maps each owner login, written in lowercase, to the GitHub account id that the login resolved to when it was first recorded. The sweep compares live results with this committed file, and a login that now resolves to a different id produces an `identity_changed` finding.